**Check the inference provider before allowing `system.message` events**

A session on a self-hosted Claude Managed Agents server can fail on every subsequent turn after it receives a `system.message` event, if the inference provider rejects `system` role messages on that model. The failures persist for that session even once the option is switched back to `false`. For this reason, verify the provider's acceptance of the `system` role on the specific model before enabling the events. The option is a per-model field in the `models.settings` catalog entry, named `system_message_supported`.